Nothing gets added to a user's existing hiring document unless the user agrees to it. To reach that agreement, Claude compares the document's sections with the reference file for the same phase, notes which components appear only in the reference, and raises all of them in a single question before any writing starts. Confirmation is the condition for the additions, and expanding the format silently is ruled out. Anthropic's Small Business plugin calls this four-part procedure the merge step of its job-post-builder skill.